The message `Plugin "formatter" is installed at project scope, not user. Use --scope project or omit --scope to auto-detect.` comes from the Claude Code shell command `claude plugin enable`. It means that the `--scope` you gave neither declares the plugin nor takes precedence over the scope that does, so Claude Code can't write an override there. Rerun with the declaring scope, here `claude plugin enable formatter --scope project`, or drop the flag and let the scope be detected.